To restrict how many fast mode tokens a Claude workspace can use each minute, first list your rate limits with the Rate Limits API and check whether fast mode limits appear for your organization. Where they do, a `model_group` entry can take a workspace override for them through the Set Workspace Rate Limits endpoint, which Claude Platform on AWS doesn't provide. Output tokens per minute are capped with the type `fast_otpm`. Cache-aware input tokens per minute are capped with the type `fast_itpmca`.